While testing, a QA engineer finds that the shopping assistant never mentions the last few options of the store's biggest product. The logs show no failure of any kind.

A size limit in Anthropic's commerce-agents repository can produce exactly this. Product details return every variant of a family (a product with options) inside one fenced result, and that result is capped at `max_fenced_chars`, which is 12,000 characters by default. Each variant is a compact row of 70 to 120 characters, so a family holds up to about sixty variants. Past the cap the result is cut short with no error, which would explain the silent logs. The backends guide therefore says to check the backend's largest family against the cap, and to serve a larger matrix as one family per leading option.